**I work with very long documents and keep bumping into Claude's upload limits. What's the recommended workaround?**

Consider dividing the larger file into smaller sections and uploading those. Splitting helps you stay within Claude's limits, which include 500MB per file in a chat, 30MB per file in a project, and 1000 pages for a PDF. Additional token limits may also apply depending on how long the extracted content is. When you plan the pieces, remember that a chat takes up to 20 files, and that a project's total content must still fit within Claude's context window no matter how many parts you create.